**Q: Am I right that a Zoom app only needs the channels read scope to see a video channel's permissions, videos and playlists, not just the channel itself?**

That's right. According to the classic OAuth scopes reference in the Zoom plugin for Claude, kept in Anthropic's knowledge-work-plugins repository, `video_mgmt_channels:read` is described as "View video channels information" and is associated with five APIs: List channels, Get channel details, List channel permissions, List channel videos and List channel playlists. The `video_mgmt_channels:read:admin` variant carries the same description and the same five APIs. Both belong to the Zoom Video Management category. Changing any of those things, such as updating a channel's permissions, falls under the `video_mgmt_channels:write` scopes instead.